Tracked revisions that the writer can accept, reject or adjust are how Claude's edits arrive when it works inside a Word document. For academic writing, Anthropic names three kinds of help: feedback on manuscripts or grant proposals, tighter methodology sections, and the structuring of arguments. Anthropic's higher education page lists the product under the name Claude for Word.